# Code review: a shell script that fetches Code Artifact versions

A teammate submitted this script for the Claude Compliance API endpoint Download Code Artifact Version Content:

```bash
curl "https://api.anthropic.com/v1/compliance/apps/code/artifacts/$ARTIFACT_ID/versions/$VERSION_ID?multi_file_format=tar" \
    -H "Authorization: Bearer $ANTHROPIC_COMPLIANCE_API_KEY" \
    -o version.tar
tar -xf version.tar
```

**Comment 1: the version header is missing.** The endpoint lists two request headers. `anthropic-version` is a string with no optional marker, while `x-api-key` is an optional string. Add `anthropic-version: 2026-10-21`. The authentication line can stay as written, because it passes the Compliance API key as a Bearer token in `Authorization`.

**Comment 2: `tar` is not a valid format.** `multi_file_format` is the endpoint's only query parameter, it is optional, and the sole value it takes is `zip`.

**Comment 3: the script assumes that an archive always arrives.** A request with `multi_file_format=zip` can still return a version as one file. The client has to look at the file name in the `Content-Disposition` header and extract the body only when that name ends in `.zip`.

The revised script saves the response headers and tests the file name first:

```bash
curl "https://api.anthropic.com/v1/compliance/apps/code/artifacts/$ARTIFACT_ID/versions/$VERSION_ID?multi_file_format=zip" \
    -H 'anthropic-version: 2026-10-21' \
    -H "Authorization: Bearer $ANTHROPIC_COMPLIANCE_API_KEY" \
    -D headers.txt -o body

if grep -i '^content-disposition:' headers.txt | tr -d '\r' | grep -q '\.zip$'; then
  unzip body
fi
```

**Follow-up for a later change:** an error after the download starts cuts the body short even though the status is `200`. The script should treat an archive as incomplete if it cannot be opened or has no `files.json` index in its top-level folder.